A platform engineer at a retailer wrote her own code to merge company-wide Slack defaults with each workspace's Claude Tag values, just to learn which configuration is really in force.

The Claude API can do that merge. Its beta endpoint Get Slack Workspace accepts `include_inherited=true`, which makes `settings` hold what applies in the workspace once the organization's Slack defaults are taken into account. Every member of `sources` then names the level a value comes from.

```bash
curl "https://api.anthropic.com/v1/organizations/claude_tag/slack_workspaces/$ID?include_inherited=true" \
    -H 'anthropic-version: 2026-10-21' \
    -H 'anthropic-beta: experimental-claude-tag-2026-10-21' \
    -H "Authorization: Bearer $ANTHROPIC_API_KEY"
```

Her code needs to handle one failure. If a settings level cannot be read, the request fails with HTTP 503 instead of resolving against that unreadable level, so she should treat a 503 as no answer.